**`-32602 Can not found tool` (Zoom MCP error)**

`-32602 Can not found tool` appears in the error reference of the `zoom-mcp` skill, which belongs to the partner-built Zoom plugin for Claude. It means the active MCP server does not expose the tool name that was requested. The fix is to re-run `tools/list`, the MCP discovery call, and use the current tool names for that endpoint.